**Q: I want to re-check a bucket that's already live in our Claude API organization. Calling activate on it again should re-run the verification, right?**

No. The Claude API's Activate External Storage endpoint runs its verification on pending storage: it verifies pending External Storage (a registered bucket in your organization's own cloud account) and makes it available.

```
POST /v1/organizations/external_storage/{external_storage_id}/activate
```

Storage that is already available, active or draining comes back unchanged, without any check. A response from activate on your live bucket therefore tells you nothing new about the bucket, because nothing was verified on that call. The check applies to storage that is still pending, such as a newly created one saved as `pending_configuration`.